**Just checking my understanding: if a machine on our floor plan has no numbers for the day, it won't be counted as 0% and pull down the averages?**

Correct. The floor layout contract in the claude-for-manufacturing plugin addresses a machine that has no row in the figures block, meaning the report's figures hold no entry for it. On the floor view drawn by `daily-production-report`, that machine appears in grey with the words "No data". It is left out of every average, and the contract is explicit that it is never shown as 0%. The rule applies when the machine's row is absent altogether. A row that exists but lacks an OEE (overall equipment effectiveness) value is handled differently and is labelled "OEE N/A".